Expecting raw bytes, the developer of a soil-testing lab's report service tries to write a downloaded chart straight to disk. Claude produced the chart by running code, and the service already holds its file id.

In the Anthropic Go SDK, `client.Files.Download` returns an `*http.Response`. The file's contents are read from `file.Body`, so saving means creating a local file and copying the body into it:

```go
file, err := client.Files.Download(ctx, id, anthropic.FileDownloadParams{})
if err != nil {
    log.Fatal(err)
}
out, err := os.Create(id)
if err != nil {
    log.Fatal(err)
}
if _, err := io.Copy(out, file.Body); err != nil {
    log.Fatal(err)
}
file.Body.Close()
if err := out.Close(); err != nil {
    log.Fatal(err)
}
```

Four calls have their errors checked: the download, `os.Create`, `io.Copy` and `out.Close()`. The response body and the local file are both closed once the copy finishes. The `id` is a `FileID` taken from a code execution result block's `b.Content.Content`, and here it doubles as the local file name.